Priya manages software for a forty-person architecture firm. Every Monday someone asks her why a tool inside Claude is showing another sign-in screen, and she wants colleagues to log in once and find their tools ready.

Anthropic's Claude changelog announced a beta for this on November 3, 2026: plugin auto-connect. On eligible plans, a plugin that an admin has set up connects automatically when a member with a matching email logs in to Claude. That member sees no sign-in page and does not have to re-authorize.

One condition decides whether it works for Priya. The plugin's MCP server, the server that Claude connects to for that plugin, has to accept Claude as a trusted issuer. A plugin whose server does not accept Claude that way will not connect automatically, so she has to check each plugin separately.